# From flags to strategy: the order of work in Steps 5 to 7

The `/review-contract` skill belongs to the Legal plugin in Anthropic's knowledge-work-plugins repository. After Claude has analyzed a contract clause by clause against the organization's negotiation playbook, three steps turn the findings into a negotiating plan.

**Step 5, Flag Deviations.** Every deviation from the playbook is classed as GREEN (Acceptable), YELLOW (Negotiate) or RED (Escalate).

**Step 6, Generate Redline Suggestions.** Each YELLOW and RED deviation now receives four items: a quotation of the current contract text, a suggested redline (specific alternative language), a brief rationale that can be shared with the counterparty, and a priority showing whether the change is a must-have or a nice-to-have. The skill's best practices add that the rationale should be professional and suitable for the counterparty's counsel, and that YELLOW items need a fallback in case the primary ask is rejected. Tone and approach vary with the relationship, whether new vendor, strategic partner or commodity supplier.

**Step 7, Business Impact Summary.** Claude then summarizes four things:

- an overall risk assessment, meaning a high-level view of the contract's risk profile
- the top 3 issues to address
- a negotiation strategy, including which issues to lead with and what to concede
- timeline considerations, meaning any urgency factors that affect the approach

For the question of what to concede, the skill's three-tier priority framework offers Tier 3, Nice-to-Haves (Concession Candidates). These items improve the position but can be conceded strategically: notice period preferences, minor definitional improvements, insurance certificate requirements, and preferred governing law if the alternative is acceptable.

Claude is also told always to remind the user that qualified legal counsel should review the analysis before it is relied upon for legal decisions.